**Text editing, code execution and web fetch tools by Python SDK release**

For web fetching, Anthropic's Python SDK added a tool on 2025-09-10 in release 0.67.0, identified as `web_fetch_20250910`. For code execution, release 0.65.0 of 2025-09-02 added `code-execution-2025-08-26`, written with hyphens rather than underscores. Text editing was covered twice that summer: release 0.53.0 on 2025-06-09 supported `text_editor_20250429`, and release 0.61.0 on 2025-08-05 supported the later `text_editor_20250728`.